One working dataset can be built from plant records that arrive separately, some as scheduled exports and some through connectors. Routings, inventory, purchase orders, production work orders, sales orders and items from an ERP (enterprise resource planning) system, either NetSuite or Infor M3, are among the records joined. In the Claude for Manufacturing plugin, data-consolidate is the skill that performs this join.